**`offline_access` in an MCP client: always send it, or never?**

Neither. It is optional and conditional. In the Model Context Protocol (MCP) authorization specification, version 2026-07-28, a client that wants refresh tokens MAY add `offline_access` to the `scope` parameter of its authorization request and its token request. That permission applies when the authorization server's metadata includes `offline_access` in `scopes_supported`, so read that field first. The list to check belongs to the authorization server, which issues the tokens, not to the MCP server. Adding the scope guarantees nothing either: the authorization server still decides whether to issue a refresh token, and the client MUST NOT assume that it will.